Aisha is building an admin dashboard with a button that retires a certificate on an MCP tunnel. She has sketched the handler to expect an empty reply or a bare success flag, and she needs to know what actually comes back before she models it.

The button maps to Archive Tunnel Certificate in the Claude API's Tunnels API, `POST /v1/tunnels/{tunnel_id}/certificates/{certificate_id}/archive`. It returns a `BetaTunnelCertificate` object, which represents a CA certificate attached to a tunnel. The reply describes the certificate itself, whose record is retained after archiving even though Anthropic no longer trusts it for that tunnel.

Her handler can therefore parse the body as a `BetaTunnelCertificate` and refresh the row from it. The request needs the `anthropic-beta: mcp-tunnels-2026-06-22` header. The Tunnels API is in research preview and may change without a deprecation period.